Halfway through a design review, a maintenance lead asks, "What happened to the hydraulic version?" It was evaluated and lost, but the write-up never mentions it, and the meeting drifts into arguing the whole comparison again.

The trade-study-report skill in Claude for Manufacturing warns about this outcome. According to the skill, an option that simply disappears from the decision memo with no stated reason invites the review to re-litigate a question that has already been answered. Its standard is that a reviewer scanning the memo can tell why each non-winning option is not the pick, without re-deriving it from the comparison table. The hydraulic version would therefore appear among the ruled-out options with its specific cause: the constraint it violated, the finding that it never won under any plausible weighting, or the weightings under which it does win.